Two operations leads at different companies compare notes over lunch. One says Claude stopped working for his staff partway through a month; the other says her company simply receives a bill after each month ends. Both are on Claude Enterprise, and the difference comes from the kind of contract. On self-serve Enterprise, the organization prepays credits, and usage pauses when those credits run out, which fits what the first lead saw. On a sales-assisted contract, consumption bills monthly in arrears, meaning the charge comes after the usage has happened. Consumption here means the pooled usage, measured in tokens, that a typical Enterprise agreement charges in addition to the per-member platform fee. Anyone unsure which arrangement applies should check the company's contract, which is the authority on its billing terms.